**What happens in the cookbook code when Wolfram Alpha returns an error status?**

*I expected the Claude Cookbook's Wolfram Alpha example to throw an exception on a bad HTTP status, so I wrapped it in try/except. Nothing got caught. Why?*

For a non-200 status, that Python function returns a string and raises nothing. In the recipe dated April 3, 2024, `wolfram_alpha_query` finishes with this check on the HTTP response from the Wolfram Alpha LLM API:

```python
response = requests.get(url, timeout=30)
if response.status_code == 200:
    return response.text
else:
    return f"Error: {response.status_code}: {response.text}"
```

A 200 yields the computed answer as text. Any other status code yields a message starting with `Error:`, followed by the code and the response body. The recipe treats that string like any other output and sends it back to Claude as the tool result.